**Q: Local review with REVIEW.md in Claude Code: one command, no special plan, just a recent version. Correct?**

Correct. To start a local code review that follows the instructions in the root REVIEW.md on your repository's default branch, run this command in Claude Code:

```
/code-review
```

Anthropic's changelog entry of Nov 30, 2026 states that the command works on any plan that includes Claude Code, so no particular tier is required beyond having Claude Code in your plan. The version requirement is specific: you need Claude Code 2.1.333 or later.